# Organization discovery in the Claude Console

Organization discovery is a Claude Console feature that connects a new user with their employer's existing Console organization during sign-up. A person who begins the sign-up flow with a business email address can find the company's organization and join it instead of creating a personal account. The organization's configuration decides what joining involves: the person either files a request or is added automatically.

## Where the feature applies

Discovery covers organization accounts on the Console only, and individual accounts are outside its scope. It isn't available until an Admin of the organization enables it. Organizations that have single sign-on (SSO) enabled can't use it.

## What the new user sees

The match is made on the email address. When the business address entered at sign-up matches a discoverable organization, the sign-up flow offers the option to join that organization. Joining is a choice, and the person can continue with a personal account instead.

One email domain can belong to more than one Console organization. If several organizations share the domain and all of them are discoverable, the person signing up is shown every one of them and selects which to join.

## Terms

- **Discoverable organization:** a Console organization whose Admin has enabled discovery for an email domain, so that people signing up with an address on that domain can find it.
- **Join request:** what a person makes by asking to join. It is approved automatically or reviewed by an admin, depending on the organization's approval mode.